**Delivering settings to Claude Desktop on 3P**

An administrator who needs to push a setting to Claude Desktop on 3P (third-party deployments) can place it in an MDM (mobile device management) profile, write it in the local configuration file, or return it from a bootstrap server. These options apply unless the setting's own entry has a label stating something different. Whether the setting also works in an Admin Console deployment is shown separately, by an Admin Console badge. The settings delivered in these ways are called managed-configuration keys; `toolSearchEnabled` is one with the badge, and `deploymentMode` is one without it.